The `multiagent` field on an agent makes it a coordinator that can delegate to a roster of other agents in Claude Managed Agents (beta). Delegation is limited to one level: a roster member must not have a `multiagent` configuration of its own. A lead agent can therefore call a reviewer and a test writer, but those two cannot be set up as coordinators of further teams.